**Halfway through setting up "Ask Your Org" in Claude. Can I add tools beyond docs, chat and email? And can I rename it?**

You can do both during the Owner setup of enterprise search on a Team or Enterprise plan. Click "+ Add more" for extra tools, then pick "Select another MCP", which opens the Connectors directory, or "+ Add custom connector". Click "Next" when your tools are in place.

The final screen lets you edit the project name. It follows the format "Ask [Name field]", so entering "Acme" makes the left panel show "Ask Acme". Add a description there as well and click "Finish set up."